Four questions organize an implementation plan: what gets edited, in which sequence, what could go wrong, and what evidence shows the change works. Each question has its own markdown heading, shown below. In an example about a claims status feature, the risk noted is an API rate limit of 50 rps, and the proof is a test file plus a screenshot matching the approved mock. This layout belongs to the example plan.md in the Build stage of "The AI-native SDLC playbook," published by Anthropic.

```
## Files that change
## Order of work
## Risks
## Proof
```